A marketing coordinator lives in Slack all day and would like to hand off small requests without opening another tool or learning a new interface. Claude Tag fits that need: it is Claude set up as a member of a Slack workspace. In any channel Claude has joined, someone can tag @Claude with a request, and Claude picks it up and works on it in the thread. The one doing the tagging can be a person or an agent. Shahboz Ibragimov, an Anthropic business development representative in Japan whose own agents tag Claude this way, wrote on October 16, 2026 that once Claude Tag is configured in a workspace "there is nothing new to learn." In his words, "You tag Claude the way you would a colleague."